An assistant response in the Python Agent SDK always comes with two values: its content blocks (`content`, typed `list[ContentBlock]`) and the name of the model that produced it (`model`). It may also carry `parent_tool_use_id`, `error`, `usage`, `message_id`, `stop_reason`, `session_id` and `uuid`, each `None` by default. The `usage` dict reports tokens per step and shares its keys with `ResultMessage.usage`. These fields together make up the `AssistantMessage` dataclass.

```python
if isinstance(message, AssistantMessage):
    print(message.model, message.content, message.usage)
```